**I've done mobile test automation for years. I assume Android-MCP still needs me to write scripts up front, or at least set up a computer-vision pipeline to find things on screen?**

Neither, according to its listing in the Claude marketplace. Android-MCP, an open-source MCP server that connects AI agents to Android devices, is described there as letting LLM (large language model) agents perform real-world tasks without relying on traditional computer-vision pipelines or preprogrammed scripts. The tasks that the listing gives as examples are app navigation, UI interaction and automated QA testing, so testing work is among its stated uses. For reaching the interface, the listing points to ADB (Android Debug Bridge) and the Android Accessibility API.